Sofia's team runs several hosted agents with Claude Managed Agents, and her manager wants to know which agent, which rollout and which runtime setup is using the tokens. She has been matching log timestamps by hand.

The Claude API's Get Token Usage By Dimension endpoint (beta; `read:analytics` or Admin API key) has three dimensions for this. `agent_id` is the agent whose session incurred the usage, `deployment_id` is the deployment that started the session, and `environment_id` is the environment the session ran in.

```
GET /v1/organizations/analytics/usage?starting_at=2026-06-01T00:00:00Z&group_by[]=agent_id&group_by[]=deployment_id&group_by[]=environment_id
```

Each field is populated only when it appears in `group_by[]`, and all three are null for usage outside a managed session. `deployment_id` is also null for sessions that no deployment started, so a row with an agent and an environment but no deployment is normal.